**Q: My understanding is that a person at Chainguard checks the output before customers see it, and it isn't sent straight from Mythos. Correct?**

That's correct. A Chainguard engineer reviews and approves every fix and every report before it reaches a customer, a practice that Chainguard's Claude Marketplace listing calls "Human review on every fix." The review covers both kinds of deliverable, the fixes and the reports, that come out of Mythos hunting for exploitable vulnerabilities in a live build of the customer's application. It is separate from Chainguard's reproducibility step, in which each finding is replayed in a fresh, isolated environment until it lands every time.